An email from IT tells a sales coordinator that Claude has been rolled out for Word. He opens a proposal on his MacBook, sees nothing new, and asks a colleague on Windows, who cannot find it either.

Both still have to activate it. After an admin deploys Claude for Word through the Microsoft 365 Admin Center, each user turns on the Claude add-in from a menu that differs by platform. On Mac, the path in Word is Tools, then Add-ins. On Windows, it is Home, then Add-ins. The coordinator uses the Tools menu, his colleague uses the Home tab, and each then signs in and starts working. Claude for Word is available to Pro, Max, Team, and Enterprise plans.